**`httpx2.Timeout` in the Anthropic Python SDK**

`httpx2.Timeout` is the object that the Anthropic Python SDK accepts in its `timeout` option when one number is too coarse. It carries separate `read`, `write` and `connect` values, and it is available after `import httpx2`.

```python
import httpx2
from anthropic import Anthropic

client = Anthropic(
    timeout=httpx2.Timeout(60.0, read=5.0, write=10.0, connect=2.0),
)
```

The simpler form of the option is a plain float counted in seconds, so `timeout=20.0` means 20 seconds. With neither form set, a non-streaming request times out after 10 minutes by default.